A city library's program coordinator is looking at event statistics. Visits come to exactly 5,000, one branch shows 0% attendance, every month has the same total, and the results support her theory about weekend events without a single exception. She wants to know what each oddity might point to.

Anthropic's Data Analyst plugin explains these red flags in its `/validate-data` skill. Counts or sums that are exact round numbers suggest a filter or default value issue. Rates exactly at 0% or 100% may indicate incomplete data. Identical values across time periods or segments suggest that the query is ignoring a dimension, which here could be the month. Results that perfectly confirm the hypothesis warrant investigation because "reality is usually messier".

Her next steps follow from those explanations: inspect the filters and defaults, check whether that branch's records are complete, and confirm that the query uses the month.